Three hours into a long debugging session, Dmitri wants to switch off the second model that has been reviewing Claude Code's work. He hesitates, remembering that changing models midway invalidated his prompt cache, the stored prefix of the conversation.

He can toggle safely. The reviewer is the advisor tool, a deprecated Claude Code feature, and enabling or disabling it mid-session with `/advisor` does not invalidate the main model's prompt cache. Unlike switching models, the toggle leaves the cached prefix intact. Guidance that the advisor has returned is also cached as part of the transcript on later turns.

```
/advisor off
```

The advisor's side works differently. Its own read of the conversation is never cached, so every advisor call processes the full transcript anew, with no reuse from one call to the next. In Dmitri's long session, each consultation rereads everything so far.